A configured MCP server's name, placed in a Claude Code hook matcher, restricts `Elicitation` or `ElicitationResult` hooks to that server; the example assumes a server called `memory`. A skill or command name is what you supply to narrow `UserPromptExpansion`. Choosing between `Bash` and `PowerShell`, the tools that can run a skill's shell command, is the filter offered by `PreSkillShellCommand`.

```json
{
  "hooks": {
    "Elicitation": [
      {
        "matcher": "memory",
        "hooks": [
          { "type": "command", "command": "/path/to/on-elicitation.sh" }
        ]
      }
    ]
  }
}
```